Code that switches thinking off works against Claude Opus 4.7 and Claude Opus 4.8 but fails with HTTP 400 once it is pointed at Claude Fable 5, 5.1 or 5.2 on the Claude API. The fix on these Fable models is to drop the whole `thinking` parameter from the request. The value that the two Opus models allow and the Fable models refuse is the `disabled` type:

```json
{"thinking": {"type": "disabled"}}
```